The marketing lead at a dental network wants to set Claude up for the team's recurring brochure work, but the option a friend at another company described seems to be switched off. The network's Claude Enterprise organization has enabled HIPAA.

The feature is Skills, and it is off by default in organizations that have enabled HIPAA. An Owner can turn it on by opening **Organization settings > Plugins & skills**, going to the "Policy" tab, and turning on **Skills**.

The Owner should weigh one point first. Skills are available to use in Claude Enterprise, but Anthropic's Business Associate Agreement (BAA), the agreement covering its HIPAA-ready services, does not cover them. Administrators who enable Skills are responsible for ensuring that their workforce uses the feature in compliance with applicable legal obligations.